**One customer's chat lost nearly all of its thinking blocks on Claude Opus 5.5. Should I mark that conversation as top severity in my preserved-thinking migration?**

Severity tiers attach to causes, so a conversation never has a tier of its own. Preserved thinking is the Claude API check that ties each `thinking` block to the `system` prompt, `tools` and messages before it. Find the edit that broke that chat and tier the edit. A system prompt re-rendered with the current date is Tier 1 (accidental), however badly one chat suffered. Rolling truncation is Tier 3 (recurring), even when the conversation in front of you lost very little. That customer's chat is evidence of how much reasoning the cause loses, which matters when you order causes inside one tier.